# Guardrails on risky actions in Claude Code 2.1.281

Claude Code version 2.1.281, released on September 23, 2026, refined four places where the tool stops an action, asks about it, or explains why it was blocked.

**Deleting files.** The dangerous-rm check looks at `rm` commands and flags removals with hazardous targets. The release added three target patterns to what it catches: a shell variable followed by a top-level directory name, a variable derived from the working directory, and a target that consists only of backslashes.

**Denials in auto mode.** Auto mode uses a permission classifier to review actions that would otherwise need a permission prompt. When an action is denied, Claude receives a denial message. Version 2.1.281 improved that message so that Claude treats the denial as covering the outcome, not only the exact command. A denied result therefore counts as denied even if a differently written command could produce it.

**The macOS sandbox.** A local dev server sometimes can't bind a port when it runs under the sandbox on macOS. The sandbox guidance was improved for that case, and Claude began pointing to the `sandbox.network.allowLocalBinding` setting.

**The Remote Control confirmation.** A person who switches back to the terminal window may still be pressing a key. The release made the options of the Remote Control confirmation briefly inactive again after the terminal window regains focus, so that such a keypress cannot answer the prompt.

Running `claude --version` shows which version is installed.